Anthropic's article "Building AI agents for startups," published November 3, 2025, names three resource constraints that it says every startup faces and that AI agents directly address. The first is time: agents reclaim hours spent on repetitive work. The second is expertise: agents supply specialized skills that a startup does not have in-house. The third is quality: agents maintain it while the company operates at startup speed.